Several engineers on Marcus's team say their long Claude Code sessions pause while the conversation gets condensed into a summary. He wants to know how long that step takes, how much it shrinks the conversation, and whether it ever fails.

That step is conversation compaction, and Claude Code logs the OpenTelemetry event `claude_code.compaction` (`event.name` `"compaction"`) when it completes. The attributes cover his questions:

- `trigger` is `"auto"` or `"manual"`.
- `success` is `"true"` or `"false"`.
- `duration_ms` is the compaction duration.
- `pre_tokens` and `post_tokens` are the token counts before and after compaction.
- `error` holds the error message when compaction failed.

Marcus can chart `duration_ms` by `trigger`, subtract `post_tokens` from `pre_tokens` to see the reduction, and list `error` where `success` is `"false"`. Both token counts are approximate, so the difference is an estimate.